**Data-handling rules in the anthropic-sdk-rust CLAUDE.md**

The CLAUDE.md contributor guide in Anthropic's anthropic-sdk-rust repository has four rules on carrying values faithfully. When API output goes into a new request, the raw data is carried across, because rebuilding it from typed properties drops whatever the SDK version doesn't model. A value meant to be omitted has its key left out and is not sent as `null`. An empty list is a real value. A helper, meaning hand-written public code built on the generated client, copies a caller's list or map first and never changes it.